Going from $0.29 USD to $0.74 USD per task moved the share of coding tasks solved from 95.3% to 96.7%, the latter in a single run. Lower on the same curve, $0.11 USD bought 87.4% and $0.21 USD bought 92.8%. These four points are the effort curve of Claude Opus 5.5 on Anthropic's SWE-bench Pro subset. In rising order of cost per task, the levels are `low`, `medium` (the default), `high`, and `xhigh`.